The Virtual Agent Knowledge Base Sync Pipeline in the partner-built Zoom plugin for Claude (anthropics/knowledge-work-plugins) moves content in its third and fourth steps, once the sync mode is chosen and the OAuth app is configured. Step three pulls content from the external source and transforms it to the KB (knowledge base) article schema. Step four upserts, meaning inserts or updates, articles, tags and categories into the Virtual Agent knowledge base.